A Claude Code output style changes how Claude responds and works with you for an entire session, so the same request doesn't have to appear in each prompt. An output style is a set of instructions covering role, tone, and response format. The built-in ones handle common wishes: Concise makes responses shorter, Explanatory adds an explanation of each change, and Proactive has Claude start work without asking routine questions.